**One event structure, two locations**

Moving a Claude Code hook definition into a plugin's hooks.json means enclosing its events in `{"hooks": {...}}`, says the hook-development skill of the plugin-dev toolkit. The events themselves keep the same structure in either place. Left unwrapped, without a `description` field and with names like these as top-level keys, they form what the skill calls the settings format, or direct format, used for user settings in `.claude/settings.json`:

```json
{"PreToolUse": [...], "Stop": [...], "SessionStart": [...]}
```